**Q: How is the Claude Platform "Additional resources" page organized? I expected one flat pile of tutorial links.**

The page, at https://platform.claude.com/docs/en/about-claude/additional-resources, sorts seven links into two groups, and tutorials are only part of it.

"Learning resources" has five entries:
- Quickstarts: deployable applications built with the Claude API
- Courses: step-by-step lessons on building with Claude
- Claude Cookbook: replicable code samples and implementations
- Use case guides: in-depth production guides for common use cases
- Glossary: key terms and concepts for Claude and language models

"Resources for AI ingestion" has two:
- API primer for Claude ingestion: a concise API guide meant for Claude to ingest
- llms.txt: an LLM-optimized documentation index

Look in the first group for your own study and in the second for material to give a model.